The hiring-screener skill, part of Anthropic's small-business plugin in the GitHub repository anthropics/knowledge-work-plugins, tells Claude to rank job candidates and leave the hiring decision to the business owner. Claude is to present candidates in order of their scores on the rubric, the set of weighted criteria used for screening, and to show evidence for each score. A verdict such as "Marcus is your hire." is the skill's example of what to avoid. The reason it gives is that the owner has context no resume carries: a reference they trust, how the person fits the crew, and what happened in the interview room.